How can a client detect that a Claude API request was eligible for Priority Tier, the legacy tier for existing capacity commitments, even when it went over the limit? Check the response headers. For a `service_tier="auto"` request on a model with a Priority Tier commitment, eligibility shows in the presence of `anthropic-priority-input-tokens-limit`, `anthropic-priority-input-tokens-remaining` and `anthropic-priority-input-tokens-reset`, along with `anthropic-priority-output-tokens-limit`, `anthropic-priority-output-tokens-remaining` and `anthropic-priority-output-tokens-reset`.